Running with credentials from the wrong AWS account is something the Anthropic Terraform provider guards against on Claude Platform on AWS (`aws`) and Amazon Bedrock (`bedrock`): it halts when the credentials are for an account other than the one configured. The check can be turned off with the value `unchecked`, which is mandatory for an API key on `aws`. On Bedrock, turning it off means the provider can't determine whether a resource is in another AWS account. The argument, required on both platforms, is `aws_account_id`.